**Fable and Mythos: does any version let me run without thinking?**

None of these six Claude API models does. Each has always-on adaptive thinking, the mode where Claude decides when and how much to think, and a request can't turn it off:

- Claude Fable 5.2 (`claude-fable-5-2`)
- Claude Fable 5.1 (`claude-fable-5-1`)
- Claude Fable 5 (`claude-fable-5`)
- Claude Mythos 5.2 (`claude-mythos-5-2`)
- Claude Mythos 5.1 (`claude-mythos-5-1`)
- Claude Mythos 5 (`claude-mythos-5`)

Dropping from 5.2 back to 5.1 or 5 therefore doesn't bring an off switch. To reduce thinking on these models, lower the `effort` value in `output_config`, where `low` is the level with the least thinking.